Reviewing a Kubernetes pull request for a moving company's crew-dispatch assistant, an engineer notices that nobody chose how the link between Claude and the private MCP (Model Context Protocol) server gets its token and certificate. The values file is silent on it.

In the Helm chart for MCP tunnels on Claude Platform (research preview, available on request), silence means the default applies. One value decides:

- `setup.enabled: true`, the default, is Managed mode. This is programmatic access, where a setup component provisions credentials and needs a Workload Identity Federation rule with the `workspace:manage_tunnels` scope.
- `setup.enabled: false` is External mode. This is manual provisioning, where the team supplies the tunnel token and certificate as secrets.

The deploy guides call these the programmatic flow and the manual flow. Their tabs read "With programmatic access" and "Without programmatic access", so the reviewer should confirm the author followed the first tab.